Bulk work in the Zoom Windows Meeting SDK sits deepest in its object tree: a call like `boCreator->GetBatchCreateBOHelper()` reaches Level 4. A specialized sub-feature, such as the breakout room creator returned by `boController->GetBOCreatorHelper()`, is Level 3. Ordinary features used once a meeting has been joined, for example `meetingService->GetMeetingAudioController()`, are Level 2. Setup done at app startup, before any join, uses `CreateMeetingService()` and `CreateAuthService()` at Level 1. This mapping of tasks to levels comes from the singleton hierarchy guide in the Zoom plugin of anthropics/knowledge-work-plugins.